**The Add key form for my Azure key in Claude shows a Client ID box. Do I paste Anthropic's client ID there? What goes in the other fields?**

Leave **Client ID** empty. For a customer-managed encryption key (CMEK) in Azure Key Vault, the flow is nearly the same on Claude Platform and Claude Enterprise:

1. Under **Encryption keys**, click **Add key**.
2. Enter a **Display name** and select **Azure Key Vault**. Claude Enterprise also has a checkbox here confirming that you have read the CMEK documentation. Click **Continue**.
3. Check that your key in Azure carries the **Organization tag** shown in the dialog box.
4. Fill in **Vault URI**, **Key name**, and **Tenant ID**, then click **Add**.

The tag check matters because verification fails on a key without the organization tag.